# Resend or stop? A decision guide for failed project tags requests

Some failures from the Claude Admin API for project tags (beta) clear when you send the same request again, and others need a change first. Use the status code and one or two questions to decide.

| What you got | Question to ask | Action |
| --- | --- | --- |
| `429` | What does `retry-after` say? | Wait that many seconds, then resend. |
| `503` | None | Resend. |
| `404` for one project | Was the project created moments ago? | If yes, resend it yourself. If no, don't retry; check the ID. |
| `404` for one tag key | Is the ID right? | Check the ID, because the API can't find that key. |
| `404` on every request | Does listing tag keys also fail? | Fix access, as described below. |

**A `503` on a `POST`.** The change might have been applied despite the error. Repeating the request leaves the same result.

**The brand-new project.** A request can return `404` for a short time after a project is created. The SDK doesn't retry this error, so your own code has to. It is the only `404` for a project that should be retried.

**The blanket `404`.** List your tag keys, keeping the Admin API key and headers unchanged. A `404` from that call shows that the endpoints aren't available to the request. Check three causes: the beta header `ce-project-tags-2026-10-09` is absent (every request needs it), the key belongs to a parent organization instead of the organization that holds the projects, or your organization has no access to project tags.